The Python and TypeScript tool runners (beta), the Claude SDK helpers that run the tool-use loop for you, resume `pause_turn` without extra code starting at `anthropic` 1.1.0 and `@anthropic-ai/sdk` 0.121.0. `pause_turn` is the stop reason that the Claude API returns when its server-side tool loop reaches the iteration limit. Every automatic resume counts toward the runner's `max_iterations`. Earlier releases don't resume, so they need a manual loop for this case.